**Q: My PC has no Windows Hello or fingerprint reader. Am I locked out of Remote Control now that Trusted Devices is required?**

You aren't locked out. Trusted Devices, which requires a verified device to view or steer Claude Code Remote Control sessions, has a path for members without a platform authenticator, meaning no Face ID, Touch ID, or Windows Hello.

In Claude Desktop, you sign in again when prompted. In a browser, you have two options: sign in again, or use a hardware security key that you already added as a passkey on your Claude account. Passkeys are added in account settings at claude.ai/settings/account#passkey, and the key has to be registered there beforehand.